**Q: I've got strict permission rules and the sandbox turned on in Claude Code, so a bad plugin is contained no matter what. Right?**

That's a mistaken assumption. Claude Code's permission rules and sandbox cover the tool calls that Claude makes. They don't cover code a plugin runs by itself. Claude Code runs all of the following outside the sandbox: a plugin's hooks, its monitors (background shell commands), its MCP servers, its LSP (language) servers, and any processes started by a mod (JavaScript the plugin runs inside Claude Code). Command hooks and monitors also have your full user permissions. Strict rules therefore don't replace reviewing a plugin before you install it.